Building every OAuth URL from one base of `https://auth.claude.com/v1/oauth/` yields three correct addresses and one wrong one in the Claude Platform OAuth beta. Appending `par`, `token` or `revoke` gives the pushed authorization request, token and revocation endpoints, which accept client-authenticated `POST` requests. The page where a person approves the request has a path without `/v1`, so it needs its own value. That page is the authorization endpoint:

```text
https://auth.claude.com/oauth/authorize
```